**Technical Briefing: Protocols and Tools of the Saily MCP Server**

*Subject.* The Saily MCP server connects AI agents to Saily, an eSIM store for travel data plans. MCP is the Model Context Protocol. The details below are those given in Saily's plugin listing in the Claude marketplace.

*Which authentication method does it support?* The server supports OAuth 2.1 with PKCE. The listing gives both the version number, 2.1, and the pairing with PKCE.

*What is MPP, and what is it for?* MPP is short for Machine Payment Protocol. The Saily MCP server supports it for direct REST-based purchases. Its role concerns buying, whereas the role of OAuth 2.1 with PKCE concerns authentication.

*How many tools are there?* The server provides six tools, the named operations that an agent can call. Two of the names begin with `get_payment_`, namely `get_payment_providers` and `get_payment_status`. Three more carry names tied to placing an order: `create_checkout`, `complete_order` and `purchase`. The remaining tool is `browse_plans`.

*What is the exact list?* In the alphabetical order that the listing uses, the tools are:

```
browse_plans
complete_order
create_checkout
get_payment_providers
get_payment_status
purchase
```

Every name is written in lowercase. Five of them join their words with underscores, and `purchase` is the only single-word name.